**Got a working curl example for firing a Claude Code scheduled task? Not sure which headers go on it.**

This shell call fires a Claude Code cloud scheduled task (formerly a routine, in research preview) that has an API trigger:

```bash
curl -X POST https://api.anthropic.com/v1/claude_code/routines/trig_01ABCDEFGHJKLMNOPQRSTUVW/fire \
  -H "Authorization: Bearer sk-ant-oat01-xxxxx" \
  -H "anthropic-beta: experimental-cc-routine-2026-04-01" \
  -H "anthropic-version: 2023-06-01" \
  -H "Content-Type: application/json" \
  -d '{"text": "Sentry alert SEN-4521 fired in prod. Stack trace attached."}'
```

It sends four headers: the bearer token, the beta header, the API version and the content type. The `text` field in the body is optional context for that run. Both the `trig_` ID and the `sk-ant-oat01-xxxxx` token are placeholders, so swap in the URL and token you copied when adding the task's API trigger. Otherwise the response is a `401` authentication error.